**Q: I built a shopping agent on the packages in anthropics/commerce-agents and now want it to handle order questions too. Does the Claude Code plugin help with extending it?**

Yes. The commerce-builder plugin for Claude Code, which lives in the anthropics/commerce-agents GitHub repository, has a command for this: `/add-commerce-flow <flow-name>`. It adds one shopping or merchant flow to a commerce agent that already exists on the reference packages. The command does three things: it copies the flow's skill from the reference, wires the tools that the flow calls, and authors the flow's first eval cases. Order questions belong to the `customer-care` flow, so you would type:

```
/add-commerce-flow customer-care
```